# Migration guide: from rewriting the prompt to appending to it

Many Claude applications rebuild their request whenever rules or tools change. That habit works against prompt caching, which reuses the cached prefix, the leading part of a prompt that is unchanged between requests. Mid-conversation system messages and mid-conversation tool changes let an application alter instructions or tool availability without invalidating what was cached before the change. In the Messages API, both arrive the same way, as a `role: "system"` message added to `messages`.

**Old habit: regenerate the top-level `system` field.** This modifies the start of the prompt, so the cache is lost for everything that follows. Append the instruction where it becomes relevant:

```json
{
  "role": "system",
  "content": [
    {"type": "text", "text": "Quote all prices in euros from now on."}
  ]
}
```

**Old habit: slip the rule into the user's turn.** The rule then counts as ordinary user text. The appended message above is applied as a system instruction, and it still preserves the cache hit.

**Old habit: filter the `tools` array.** Because `tools` comes first in the cached prefix, any edit costs the cache for the entire conversation. Keep the array fixed, send a beta header such as `inline-tools-2026-09-15` on the Claude API, and append a removal. This part is in beta.

```json
{
  "role": "system",
  "content": [
    {
      "type": "tool_removal",
      "tool": {"type": "tool_reference", "name": "get_weather"}
    }
  ]
}
```

**Moving to Managed Agents.** The mechanism for instructions differs in that product. An agent's `system` field is fixed for the length of a session, so the application sends a `system.message` event. The instruction holds for the turn in which the event is sent and for all turns after it.